Someone who has Confidential Information Memorandums (CIMs) and filings in hand and wants a data pack built from them would use the skill named datapack-builder. Someone who needs the memorandum itself drafted would turn to cim-builder instead. Anthropic ships these two skills in the Investment Banking Plugin, which is kept in the anthropics/financial-services repository on GitHub.